**Output required from an `sshHostCommands` command**

The command in a Claude Desktop `sshHostCommands` entry creates a remote machine and reports where to connect. It must print the host on standard output, print nothing else there, and exit with code 0. Two formats are accepted. The first is one line containing `host` or `user@host`, written like the `ssh_host` parameter of an SSH link (a `claude://code/new` link that opens Desktop's new-session page for a host):

```text
dev@devbox-1234.example.com
```

The second is one JSON object.